Product photos at an online shop are 1500×1500. The shop's developer checks only that both sides are under 1568 pixels and assumes a standard-tier Claude model sees them untouched. That check is incomplete.

In `resized_size()`, the Python reference implementation from Anthropic's vision coordinates guide, an image of size w×h fits only when three conditions hold:

```python
math.ceil(w / 28) * 28 <= max_edge
math.ceil(h / 28) * 28 <= max_edge
math.ceil(w / 28) * math.ceil(h / 28) <= max_tokens
```

Each side is rounded up to a multiple of 28 before it is compared with the edge limit. The third line counts visual tokens, one per 28×28-pixel patch.

A 1500-pixel side rounds up to 1512, which passes the standard tier's 1568-pixel limit. But 54×54 patches make 2916 tokens, over the standard tier's 1568, so the photo gets scaled down. It fits claude-sonnet-5, a high-resolution-tier model with limits of 2576 and 4784.